# Questions and Answers: Who Decides What in the MCP Infrastructure Working Group

These answers concern decisions about the own work of the Infrastructure Working Group (Infrastructure WG), the Model Context Protocol (MCP) group responsible for shared infrastructure and automation.

**Who leads the group?**
The initial Leads are David Soria Parra (DSP) of Anthropic, Den Delimarsky of Anthropic and Sambhav Kothari of Bloomberg. On GitHub, Soria Parra is @dsp and @dsp-ant, Delimarsky is @localden, and Kothari is @sambhav.

**What can the Leads decide on their own?**
They have autonomous authority over meeting logistics and scheduling and over the group's priorities.

**Do the Leads also choose technical designs?**
Infrastructure and automation design within the group's scope is decided by Infrastructure WG consensus.

**Who handles everyday upkeep?**
Routine maintenance of infrastructure that the Infrastructure WG owns is decided by infrastructure maintainers, who act within agreed policy.

**Can the group widen its own remit?**
It cannot do so alone. Expanding the scope of the Infrastructure WG requires Core Maintainer approval.

**How is a new Member approved?**
Infrastructure WG Member sponsors approve new Members. Access is managed in the modelcontextprotocol/access repository on GitHub.

**Where can the group's priorities and tasks be seen?**
Tasks are tracked as GitHub issues in the relevant repositories, and contributors can pick them up according to their availability. The charter also plans a shared GitHub Project board that will show priorities, owners, status and target dates.